From 54.5% at the bottom to 62.5% at the top, eight model-and-effort settings landed in a fairly narrow band on 44 fully graded research tasks. Pre-release Claude Fable 5.2 held the two lowest spots (54.5% at `low`, 55.0% at `medium`). Claude Sonnet 5.5 at `high` followed with 57.2%, then Fable 5.2 at `high` with 57.7% and Claude Opus 5.5 at `medium` with 59.6%. Claude Fable 5.1 took the top three places: 60.2% at `low`, 62.1% at `medium`, and 62.5% at `high`. Anthropic measured these on DeepResearch Bench II on November 3, 2026.